Mechanics using a car-repair diagnostic agent complain that it chats too much between lookups. The developer tells the agent, built on the Claude API, to drop its commentary between tool calls, times one request, and sees it come back sooner.

That single request is the wrong instrument. The edit changes what the model writes across the task, and in an agent, shorter replies change what happens next. One call cannot show how the later steps of a diagnosis turn out. Any latency change that alters what the model sees or writes across a task is measured on the project's whole eval, meaning its full set of tasks scored for quality. The developer runs the current agent and the quieter one on the same repair cases in the same run, then checks both that the wait fell and that quality held.